A planetarium volunteer keeps a spreadsheet of planet distances for the lobby kiosk and retypes the Mars figure by hand. She wants the kiosk to answer how far away Mars is right now.

Giving Claude the Wolfram Alpha LLM API as a tool fits, because the figure is fetched when the question is asked. The Claude Cookbook recipe published April 3, 2024 (Anthropic Python SDK, model set to `claude-haiku-5-5`) sends "What is the distance between Earth and Mars?" to a tool named `wolfram_alpha`.

In the example run, the tool returned a "Current result" of 2.078 au (astronomical units), along with unit conversions and a light travel time of 17 minutes in vacuum. Claude reported it as the current distance: 2.078 au, 3.109×10^8 km or 193.2 million miles. That figure belongs to that one run, so the kiosk should call the tool instead of storing it.